The night before a board meeting, the founder of a small subscription software company pulls three numbers from a new query: users, revenue and signup conversion. She cannot tell whether they are believable.

For any key number, the `/validate-data` skill in Anthropic's Data Analyst plugin prescribes a magnitude check, which it calls a "smell test". Each type of metric gets its own question:

- **User counts** should match known MAU/DAU figures, meaning monthly and daily active users.
- **Revenue** should be in the right order of magnitude versus known ARR, the annual recurring revenue.
- **Conversion rates** should be between 0% and 100% and should match dashboard figures.

Most of these checks compare the new result with a figure she already has. She lines up her active-user counts, ARR and dashboard conversion rate beside the query output, and she can give `/validate-data` the SQL queries together with their results.